A platform engineer approves the tools that his company's developers add to their setups. Before signing off on a review plugin, he wants to know at which moments it runs during a session, apart from when someone asks for it.

Verity by Codacy, listed in the Claude marketplace, includes six hooks, each tied to an event that triggers it. `SessionStart` runs when a session starts and `SessionEnd` runs when a session ends. `UserPromptSubmit` runs when a prompt is submitted. `PreToolUse` runs before a tool call. `Stop` runs when Claude finishes responding, and `PostCompact` runs after a conversation is compacted. With that list, the engineer can record six trigger points in his review: both ends of a session, prompt submission, the moment ahead of a tool call, the end of a response, and the point after compaction.